The Claude Messages API message `uses async tools, which that model does not support` concerns the request's `fallbacks` list of fallback models. This 400 error occurs when the request uses async tools and a model in that list doesn't support them. Go through `fallbacks` and either remove each unsupported model or replace it with one that supports async tools. If that empties the list, omit `fallbacks` from the request.